A fitness-app developer has already created an agent and a cloud environment in Claude Managed Agents, and now needs to launch an actual run from Java and log an identifier for it. A run is a session. Describe it with `SessionCreateParams.builder()` from `com.anthropic.models.beta.sessions` and pass it to the beta sessions API of the Java SDK:

```java
var session = client.beta().sessions().create(SessionCreateParams.builder()
    .agent(BetaManagedAgentsAgentParams.builder()
        .id(agent.id())
        .version(agent.version())
        .build())
    .environmentId(environment.id())
    .asyncTools(BetaManagedAgentsSessionAsyncToolsEnabledParams.builder().build())
    .title("Quickstart session")
    .build());
System.out.println("Session ID: " + session.id());
```

`.agent(...)` points at the existing agent, which carries the model, system prompt and tools. `.environmentId(...)` names the environment, `.asyncTools(...)` enables async tools, and `.title(...)` labels the session. The identifier to log is read from the returned object with `session.id()`.